Over a long chat, a car-repair diagnosis assistant goes to a smarter model five or six times for a plan. Much of what that model reads stays the same from one consultation to the next, and the developer wants the unchanged part reused.

The assistant is built on the Claude API's advisor tool (beta), in which an executor model generates most tokens and an advisor model supplies guidance. Setting `caching` on the advisor tool definition gives the reuse:

```json
{
  "type": "advisor_20260301",
  "name": "advisor",
  "model": "claude-opus-4-8",
  "caching": {"type": "ephemeral", "ttl": "5m"}
}
```

Each advisor call then writes a cache entry at the configured TTL (time to live), so later advisor calls in the conversation read the stable prefix of the advisor's prompt. The `ttl` accepts `"5m"`, the default, or `"1h"`. Without `caching`, the advisor's prompt is not cached.